Credits are how usage is paid for on a self-serve Claude Enterprise plan. The organization purchases them upfront, and they draw down as the team uses Claude and Claude Code. All credits sit in one pool shared across the organization, so any team member can draw from it. When the credits run out, usage stops until an Owner, a Primary Owner, or a custom role with the Billing permission set to "Can manage" purchases more. Plans bought through AWS Marketplace are billed monthly in arrears instead.